**What the search nudge for Claude Fable 5.1 covers**

Anthropic's search nudge is system prompt text for Claude Fable 5.1, which at `low` effort is less likely than Claude Fable 5 to search. It applies to two groups of names: those that the model doesn't confidently recognize, and those from fast-moving areas like AI models and developer tools, where things shift within months. For either group, reformulated queries are allowed, but the user's own wording must also be searched:

```text
search before answering, and include the name as the user wrote it in at least one query alongside any reformulations
```